Reviewing the code of a dog-grooming appointment app calls for no browsing, so its developer wants the reviewing agent kept off web search and page fetching. She is also unsure where the approval setting goes for ready-made tools and for her own.

In Claude Managed Agents (beta header `managed-agents-2026-04-01`), the toolset entry in `tools` on `POST /v1/agents` settles the first point:

```json
{
  "type": "agent_toolset_20260401",
  "default_config": { "permission_policy": { "type": "auto" } },
  "configs": [
    { "name": "web_fetch", "enabled": false },
    { "name": "web_search", "enabled": false }
  ]
}
```

`configs` turns both web tools off by name. Setting `enabled` to true is for jobs that, as described, need the web, and a general-purpose job stays off.

Placement of the policy differs by entry. The toolset nests `permission_policy` under `default_config`, whereas a `"type": "custom"` tool puts `"permission_policy": { "type": "auto" }` at the top level of its own entry. With `auto`, calls can pause for approval, and an unwatched run should answer `deny`.